**Q: My old notes say to clear a project's local data with `claude project purge`, but a coworker types `claude purge`. Which is right?**

It depends on your Claude Code version. Before v2.1.288, the command was named `claude project purge`. From v2.1.288 on, the name is `claude purge`:

```bash
claude purge ~/work/my-repo
```

Your notes describe the earlier name, and your coworker is using the current one. `claude purge` deletes the state Claude Code holds for one project, including its transcripts and auto memory, its matching prompt lines in `history.jsonl`, and its entry in `~/.claude.json`. It prints the deletion plan and asks for confirmation first. Update your notes to the shorter name if you run v2.1.288 or later.